**Q: A coworker told me I have to put my Anthropic API key into the code that creates the client. Is that the only option?**

It is one of two. The evaluation output in the Claude Cookbook's "Retrieval augmented generation" guide (July 2, 2024) lists both ways to give the Anthropic SDK your API key:

1. Pass the key directly when you create the Anthropic client.
2. Set it as an environment variable named `ANTHROPIC_API_KEY`.

Either method specifies the key, so your coworker's approach works but isn't required. If you copy sample code for either one, check that it uses Anthropic's SDK. In that guide's recorded run, the judge model, Claude 3.5 Sonnet, rejected an answer on this topic because its TypeScript example used OpenAI's SDK syntax.